**Should every suggested prompt addition go in at once?**

No. Text added for Claude Fable 5.2 should answer a behavior that has shown up in testing, and each addition goes in separately so that its effect and its token cost can be measured on your tasks. The behaviors to look for are early stops, silence during long turns, excess delegation, needless approval requests, and code added onto where restructuring was wanted. Finding them is the job of the step that comes before any additions in the migration order: running your longest agentic tasks.